One headline-suggestion assistant serves a local newspaper in three ways: the staging desk should always get the newest instructions, the print edition must stay on an approved setup, and an April Fools' issue needs a different tone for a day. The developer considers keeping three copies of the assistant. With Claude Managed Agents, one versioned agent covers all three, because the form of the required `agent` field on session creation decides which configuration runs.

| Need | `agent` value |
|---|---|
| Follow the latest version | `"agent_abc123"` |
| Stay on one version | `{type: "agent", id, version}` |
| Change settings for one session | `{type: "agent_with_overrides", id, version?, ...}` |

Staging passes the bare ID string, print passes the pinned object, and the joke issue overrides `system`. The override form also accepts `model`, `tools`, `mcp_servers` and `skills`, and applies to that session only.